**Okta SSO for Claude: supported organizations**

Okta SSO for Claude is single sign-on (SSO) in which Okta acts as the identity provider, the system people sign in through to reach Claude. It can be configured for three kinds of organization: Claude Team plans, Claude Enterprise plans, and Console organizations. A Console organization has one extra condition, which is that it must have a parent organization. That parent organization requirement is stated for Console organizations specifically.